**Is the audit calendar in the Operations plugin's compliance skill just a list of audit dates?**

It holds more than that. In the compliance-tracking skill from Anthropic's anthropics/knowledge-work-plugins repository, the audit calendar covers three kinds of timing. The first is upcoming audit dates and deadlines. The second is evidence collection timelines, and the third is remediation deadlines. So the calendar tracks the schedule for gathering evidence and for remediation work as well as the audits themselves. It sits beside three other components in the skill: control inventory, evidence management and gap analysis.